**Connecting a model grader to each test case**

A prompt evaluation that uses a model grader needs a step that generates an output, has it graded, and records the result. The record keeps four things: the output, the test case, and the score and reasoning pulled from the grader's evaluation.

```python
def run_test_case(test_case):
    output = run_prompt(test_case)
    model_grade = grade_by_model(test_case, output)

    return {
        "output": output,
        "test_case": test_case,
        "score": model_grade["score"],
        "reasoning": model_grade["reasoning"]
    }
```

In the Claude with Amazon Bedrock course on Claude Academy, this Python step is `run_test_case`, where `run_prompt` produces the output and `grade_by_model` is the grader.